Which cloud can host a warranty-support assistant that answers in Arabic and French? An appliance maker's architect is comparing vendors, and part of the design uses Managed Agents while the rest uses the Messages API.

Claude's multilingual support is stable on seven platforms, but the APIs for which it is listed differ between them:

| Platform | Multilingual support listed for |
| --- | --- |
| Claude API | Messages API, Managed Agents |
| Claude Platform on AWS | Messages API, Managed Agents |
| Claude Models on Google Cloud (Anthropic managed) | Messages API, Managed Agents |
| Amazon Bedrock | Messages API |
| Amazon Bedrock (bedrock-runtime) | Messages API |
| Claude Models on Google Cloud (Google managed) | Messages API |
| Microsoft Foundry | Messages API |

The Messages API part of the assistant fits any of the seven. For the Managed Agents part, the first three rows are the platforms on which multilingual support is listed.